**Q: The asset-comps map I got has no Sources list at the end. Did something go wrong?**

Not necessarily. The asset-comps skill in Anthropic's anthropics/life-sciences repository leaves Sources out of the competitive map if there is nothing to put in it.

That list has a narrow job. It is numbered, and it holds reference-list citations and licensed records only. Anything already linked inline, in a paragraph or a table cell, isn't repeated there. A map that has no reference-list citations and no licensed records therefore has no Sources heading, and its citations are the inline links beside the facts and figures they support.